The `$OUTPUT_DIR` variable points to a new, empty directory on every `bash_code_execution` call made by the Claude API's code execution tool. Capture happens when the command completes: each file then sitting at the directory's top level becomes a `file_id` entry in the result's `content` list, which you can download with the Files API. Files inside subdirectories aren't at the top level and aren't returned. The next Bash call begins with another empty directory.